The RainFocus connector for Claude has stated prerequisites. A user needs a RainFocus account that has Integration Suite access, and also needs a configured MCP Profile. MCP Profiles is the OAuth-secured AI agent connectivity layer within RainFocus Nexus, and the Integration Suite is where it gets configured. These requirements appear on the connector's Claude marketplace listing.